**After an edit with the Descript plugin for Claude**

The Descript plugin for Claude offers three paths once editing is done, according to its Claude marketplace listing. The user can publish the video. They can instead export captions or a timeline for use in another editor. The third path is to open the project in the Descript editor and finish it by hand.